The `limit` query parameter of the Claude API's beta List Effective Spend Limits endpoint (Claude Enterprise organizations only) caps the number of members on a page, not the number of rows. It defaults to 20 and accepts values from 1 to 1000. Pagination is by member, and all of a member's period rows stay on the same page, so a page may carry more rows than `limit`.

```bash
curl 'https://api.anthropic.com/v1/organizations/spend_limits/effective?limit=100' \
    -H 'anthropic-version: 2026-10-21' \
    -H "Authorization: Bearer $ANTHROPIC_API_KEY"
```